**Troubleshooting grants in Claude Enterprise custom roles**

On Claude Enterprise plans, a grant is a program that Anthropic issues to an organization, and members receive it through a custom role. These are the common problems and their fixes.

**There is no Grants page, or the role's Models tab has no Grants section.**
Either Anthropic hasn't issued the organization a grant yet, or your role can't view it. These pages are available only on Enterprise plans. Contact your Anthropic account team or one of your organization's Owners.

**The grant checkboxes in the role editor are grey.**
Hovering over a box shows "Only organization owners can change which grants this role has." Assigning grants is limited to Owners and Primary Owners, so ask one of them to edit the role.

**A role shows "Grant withheld", or the Grants page shows "Action required."**
The grant isn't in effect for a role, or it is on hold. Go to Organization settings > Grants and fix the requirements that aren't met. When nothing there needs fixing, contact your Anthropic account team.

**The role editor warns about a member cap.**
Some grants limit how many members can have them. The warning reads: "This role will exceed the member cap of … for the … grant. Everyone in this role will lose access until the member cap is restored." The loss of access applies to everyone in the role, not only to the people who pushed it past the limit. Reduce the number of members in the groups of the roles that have this grant.